**Should a Claude API key be committed with a project's code?**

A developer who has just created a Claude API key in the Claude Console might be tempted to add it to the project's tracked files and commit it with the code. Anthropic advises against this. The key needs secure storage, for example in a secrets management system, and the location Anthropic specifically says to avoid is version control.